Farah supports analysts who work only in Claude Desktop. She switched off the option to add outside plugin catalogs and wants to be sure that the Claude Code sessions embedded in the app follow suit.

Claude Desktop 2.16120.0 or later handles this through parent settings, the settings an app passes when it starts Claude Code. When its managed configuration turns user-added plugin marketplaces off, it sends a `strictKnownMarketplaces` allowlist. Claude Code v2.1.282 or later honors that list when the winning managed source doesn't set one, even with all five `allowManaged*Only` locks on.

Farah checks both version numbers and confirms that `parentSettingsBehavior: "merge"` is deployed in managed settings. Without that opt-in, Claude Code can ignore parent settings, and plugins already installed from user-added marketplaces can keep loading. If her fleet restricts marketplaces itself, she sets `strictKnownMarketplaces` in the winning source.